Supplying a GitHub token for cloning does not authenticate GitHub MCP calls in Claude Managed Agents (beta), because the two are separate credentials. The clone token, `authorization_token`, is what the git proxy uses when the agent pushes a branch via `bash` after editing the mounted repo. The GitHub MCP OAuth credential lives in a vault attached to the session. That vault credential authenticates the last step of the pull request workflow, the MCP `create_pull_request` tool.